Box is the example that the law-student plugin's cold-start-interview skill, in Anthropic's claude-for-legal repository, uses to show how Claude should explain connecting a missing connector. In Claude Cowork the path is Settings → Connectors → Add → Box → sign in. In Claude Code the user adds the Box MCP to their config or does it via `/mcp`. The plugin works without Box, in which case the user pastes documents, but connecting it makes document pulls automatic.